`result.message.content` holds the content blocks of a succeeded Message Batch result in the Claude API Ruby SDK. Each block has a `type`, and those of type `:text` carry a `text` value. Using `filter_map` keeps the text of those blocks, and `join` combines it into one string.

```ruby
result = entry.result # entry yielded by results_streaming
text = result.message.content.filter_map { |block| block.text if block.type == :text }.join
```